Permission granted does not guarantee delivery, so a gated email handler for the Go beta tool runner (`BetaToolRunner`, Claude API) still has two outcomes to report after its approval check. If `sendEmail` fails, its error goes out beside an empty content union:

```go
return anthropic.BetaToolResultBlockParamContentUnion{}, err
```

If the send works, the handler confirms the recipient in text and returns `nil` as the error, placing an `anthropic.BetaTextBlockParam` in the union's `OfText` field:

```go
return anthropic.BetaToolResultBlockParamContentUnion{OfText: &anthropic.BetaTextBlockParam{Text: "sent to " + input.To}}, nil
```